**Questions and answers: the broad model lists for keep-tail compaction**

*What is the feature?* Keep-tail compaction shortens a Claude conversation by summarizing early turns and keeping the latest ones verbatim. It runs on the Messages API under the `compact-2026-09-04` beta.

*Where is it offered?* It has beta status on the Claude API, Amazon Bedrock, Amazon Bedrock (bedrock-runtime), Claude Platform on AWS, Claude Models on Google Cloud (Google managed), and Microsoft Foundry, whether hosted on Anthropic or on Azure. Model support varies among them.

*Which platform covers the most models?* The Claude API does, with eighteen: Claude Haiku 5.5; Claude Sonnet 4.6, 5, 5.5 and 5.6; Claude Opus 4.6, 4.7, 4.8, 5, 5.5 and 5.6; Claude Fable 5, 5.1 and 5.2; and Claude Mythos 5, 5.1, 5.2 and Mythos Preview. Mythos Preview is listed on no other platform.

*How do Google Cloud and Anthropic-hosted Foundry compare?* Claude Models on Google Cloud (Google managed) and Microsoft Foundry (hosted on Anthropic) share one list. It holds Haiku 5.5; Sonnet 4.6, 5, 5.5 and 5.6; Opus 4.6, 4.7, 4.8, 5, 5.5 and 5.6; Fable 5, 5.1 and 5.2; and Mythos 5, 5.1 and 5.2, which is the Claude API set minus Mythos Preview.

*And bedrock-runtime?* Amazon Bedrock (bedrock-runtime), reached through the InvokeModel API with the beta in the request body, supports Haiku 5.5; Sonnet 4.6, 5, 5.5 and 5.6; Opus 4.6, 4.7, 4.8, 5, 5.5 and 5.6; Fable 5, 5.1 and 5.2; and Mythos 5.1 and 5.2. Claude Mythos 5 is not on that list.